**Q: I set my saved login in Claude to "Always allow," so it lasts forever, right?**

No. A password stored in Claude's saved logins expires 90 days after you last saved it, and the permission mode makes no difference: "Always allow" and "Ask every time" follow the same limit. Once a password expires, it can't be used, and Anthropic deletes it from its database. The rest of the entry behaves differently. The site and the username don't expire automatically, so they stay in your list until you remove the login yourself. Saved logins, which let Claude sign in to websites for you in its browser, are in beta and rolling out gradually on Pro, Max, and Ultra plans in the US.